A support coordinator at a fitness-booking company splits incoming mail between newer agents and experienced ones. This morning she holds a forgotten password, a question about an invoice line and a calendar sync that keeps failing, and she is unsure who should take each.

The routing rules in the ticket-triage skill of Anthropic's customer-support plugin assign tickets by category and complexity. Tier 1, frontline support, takes how-to questions, known issues with documented solutions, billing inquiries and password resets. Tier 2, senior support, takes bugs requiring investigation, complex configuration, integration troubleshooting and account issues.

By those rules the password reset and the invoice question go to Tier 1, and the failing sync goes to Tier 2 as integration troubleshooting. Claude's triage output names the team under "Route to" and gives brief reasoning under "Why."